Vaults are an authentication feature of Claude Managed Agents, which is in beta on Claude Platform. They let a developer register per-user credentials when creating sessions. Two details define the feature: the credentials are per user, and the registration is tied to session creation. Vaults serve a different purpose from outcomes, another Managed Agents feature, which set a target result and a grading rubric for a session and concern the quality of the agent's work.